# Design note: keeping agent model names portable across cloud providers

Agents on a self-hosted Claude Managed Agents server should carry Claude API model IDs, such as `claude-opus-5-6` or `claude-haiku-4-5`. Provider-specific naming belongs in the `inference` block of the server's settings file, because the server translates IDs. The `model_id_overrides` setting maps a Claude API ID to the ID that a cloud account uses, and both must name the same model.

**Amazon Bedrock (`bedrock`).** The server adds `us.anthropic.` in front of every model ID unless told otherwise, and the result names a cross-region inference profile. A value such as `global.anthropic.` in `inference.model_id_prefix` selects another profile family. An individual override looks like `claude-opus-5-6: us.anthropic.claude-opus-5-6`.

**Claude Models on Google Cloud (Google managed) (`vertex`).** The required `region` is an Agent Platform location that offers the models, or `global`. Calls are made in and billed to `project_id`. Overrides are optional:

```yaml
inference:
  provider: vertex
  region: global
  project_id: my-project
  model_id_overrides:
    claude-haiku-4-5: claude-haiku-4-5@20251001
```

**Microsoft Foundry (`foundry`).** Requests address deployments, and the model ID serves as the deployment name. A deployment named after its model ID needs no mapping. One named differently does, for example `claude-opus-5-6: team-a-opus`.

**Limits.** An unchanged agent definition works only under providers that serve its model. Certain tools and agent settings also vary with the inference provider, so a review of per-provider feature support comes before any provider decision.